A Mac process running from `~/.claude-science/bin/claude-science` is the copy of the program that the closed Claude Science desktop app uses when it opens in a browser tab. When the app opens in its own window instead, the program runs from within the app itself. That app is named **Claude Science**, and it sits either in **Applications** or in the **Applications** folder in the member's home folder.